Error messages, empty states, CTAs and other microcopy can be drafted or reviewed in Claude Cowork with the `/ux-copy` skill. To get it, add the Design plugin, which contains the skill; where an admin controls plugins, Design might not be offered yet. UX writing is only part of what that plugin handles, since it also helps with design critique, accessibility audits, research synthesis, design system management and handoff to developers.